Priya is a backend developer whose team will reach Claude through Amazon Bedrock. She has been piecing things together from scattered forum answers and wants one ordered path from a first request to agents.

Claude Academy offers a course that matches: "Claude with Amazon Bedrock". It opens with a course introduction that includes an overview of Claude models. Eight modules follow in this order: Working with the API, Prompt evaluations, Prompt engineering, Tool use, Retrieval Augmented Generation, Features of Claude, Model Context Protocol and Agents. A final assessment comes after them.

Priya can find it among the Courses on Claude Academy and follow the outline from the top. The sequence takes her through basic requests, then measuring and improving prompts, then tools and retrieval, and ends with the Model Context Protocol and agents.